For search results that are more relevant to where a person is, a Claude Messages API request can pass approximate location details to web search. The country goes in as a two-character ISO code such as `DE`, never a full name, and the time zone as an IANA name. City, region and time zone allow between 1 and 255 characters apiece, and any of the four details can be omitted. They sit beside `type: "approximate"` in the `user_location` object of the `web_search_20250305` tool.

```json
"tools": [
  {
    "type": "web_search_20250305",
    "name": "web_search",
    "user_location": {"type": "approximate", "country": "DE", "timezone": "Europe/Berlin"}
  }
]
```